# Tutorial: writing your first `provider "anthropic"` block for the Claude API

**Step 1: Get the organization ID.** Run `ant auth status`, or open the Organization settings page in the Claude Console. The Anthropic Terraform provider requires `organization_id` in each provider block that targets the Claude API. The cloud platforms take other arguments instead.

**Step 2: Decide whether to add a workspace ID.** The `workspace_id` argument is optional on the Claude API and adds a check on the workspace. Copy the value from Workspaces in the Claude Console.

```hcl
provider "anthropic" {
  organization_id = "00000000-0000-0000-0000-000000000000"
  workspace_id    = "wrkspc_00000000000000000000000"
}
```

**Step 3: Work out which credential this block will use.** It sets no `profile`, `api_key`, or `auth_token`, which the provider would use ahead of anything else. The search therefore continues with `ANTHROPIC_API_KEY`, then `ANTHROPIC_AUTH_TOKEN`, then the profile that `ANTHROPIC_PROFILE` names, then the federation environment variables, and finally the active profile. The first one present wins.

**Step 4: Run a plan.** The provider compares the credential's organization with the pinned ID before any plan or apply. A mismatch ends the run with this message:

```text
the configured credentials belong to organization 11111111-..., but the
provider is pinned to organization_id = 00000000-...; refusing to plan or
apply. Use credentials for that organization or update organization_id
```

**Step 5: Fix a mismatch deliberately.** Either supply credentials from the pinned organization or change the ID. Changing the ID once resources exist needs care. After a switch of organizations, the provider can stop with `Resource belongs to another organization`, but a plan might instead propose creating a resource again. Applying that plan leaves the original resource outside Terraform.